**Designing a dispatcher for custom tool calls in Claude Managed Agents. What should line one do: look up the handler, parse the input?**

Neither comes first. Start by reading `evaluated_permission` on the `agent.custom_tool_use` event, which is the event a session emits when the agent calls one of your custom tools. Two values change what your dispatcher does:

- `ask`: the call needs confirmation, and that confirmation has to happen before the tool executes.
- `deny`: leave the call alone. The tool isn't executed, and your code sends no answer for it, not even an error message as a result.

Handler lookup and execution belong after that branch. In the Java SDK, the eventual output travels as a `BetaManagedAgentsUserCustomToolResultEventParams` event, so a denied call should never reach the code that builds one.